While Claude is reading product reviews in her browser, a customer-support lead sees it start doing something that she never asked for. She wants to tell Anthropic but isn't sure where such a report belongs.

Claude in Chrome has three routes for reporting issues:

- **Thumbs up or down:** rate Claude's responses in the side panel.
- **Suspected prompt injection:** report it if Claude behaves unexpectedly.
- **Support:** contact Support for technical issues or account problems.

Her case, unexpected behavior, fits the second route, so she should report it as suspected prompt injection. A merely unhelpful answer would call for a thumbs down, and an account problem would go to Support. Anthropic uses this feedback to improve Claude's browser capabilities and safety measures.